# Briefing: what spans exported to an Anthropic telemetry destination contain

**Subject.** The `anthropic_beta_telemetry_destination` resource of the Anthropic Terraform provider, which is in public beta, configures an OpenTelemetry endpoint for a set of workspaces. Its `traces` block accepts four optional arguments: the strings `content_mode` and `endpoint_url`, the Boolean `enabled` and the number `max_content_bytes`. Two of them govern span contents.

**Kind of data.** `content_mode` has two available values, `"metadata_only"` and `"content"`. A new destination gets `metadata_only` by default. Choosing `content` adds model prompts, responses, and tool inputs and outputs to the exported spans. On update, `null` sets `metadata_only`.

**Amount of data.** `max_content_bytes` caps the bytes of content in one exported span, at any value from 1 up to the API's maximum. With `null`, or with the argument left out on create, there is no bound apart from the API's maximum. A value that is too high produces an error that states the maximum.

```terraform
resource "anthropic_beta_telemetry_destination" "example" {
  endpoint_url = "https://gateway.example.com"
  workspaces   = { all = {} }
  traces = {
    content_mode      = "content"
    max_content_bytes = 1024
  }
}
```

**Warning on stopping content export.** Deleting the `content_mode` line from the configuration above does not stop the export of content. In Terraform, the destination keeps its current value when `content_mode` is removed, so it stays at `content`. The way back is to state the other value:

```terraform
  traces = {
    content_mode = "metadata_only"
  }
```